**Backward compatibility of SEP-1730**

SEP-1730, the Model Context Protocol (MCP) proposal created 2025-10-29 to establish an SDK tiering system, added a new classification with no breaking changes. It made three compatibility points: existing MCP SDKs continue to function, classification was opt-in initially, and existing SDKs received a grace period to achieve tier status. The proposal has since reached Final status and is preserved as a historical record, so the current MCP specification and its changelog hold the authoritative requirements.